# Code Review: A Claude Tag Block Entry That Leaves a Gap

A teammate proposes this body for `POST /domains` in the Claude Tag API (beta, for Claude Enterprise organizations). A domain entry is a rule on a Claude Tag Bundle, and this one is meant to block all traffic to one host.

```json
{
  "match": {
    "hosts": ["files.example.com"],
    "ports": [443],
    "methods": ["GET", "HEAD", "POST", "PUT", "PATCH", "DELETE", "OPTIONS"]
  },
  "action": {"type": "block"}
}
```

**Comment 1: the method list isn't exhaustive.** Those seven names are all the values that `methods` accepts, but a block entry stops only the methods it names. A `PROPFIND` request isn't blocked by this entry. Setting `methods` to `null` blocks every method.

**Comment 2: the port list shrinks the block.** With `[443]`, requests on other ports don't match. A block entry accepts `null` for `ports` to cover them all. That option doesn't exist for allow entries, whose ports must be a list.

**Comment 3: the defaults already do this.** When a block entry is added without `ports`, `methods` or `path_patterns`, it covers every port, method and path. An allow entry differs: its defaults are port `443` and `GET`, `HEAD` and `OPTIONS`, on every path.

The revised body states the intent explicitly:

```json
{
  "match": {
    "hosts": ["files.example.com"],
    "ports": null,
    "methods": null,
    "path_patterns": null
  },
  "action": {"type": "block"}
}
```

**Follow-up question: what if reads should be permitted?** To let just some methods through, name the host in an allow entry and list those methods there. Check the other rules too, since an unlisted method still goes through when a credential or a different allow entry matches it.